Can an organization that is blocked from sending `POST` requests to the Claude Tag API still remove things? Yes: its `DELETE` requests go through. It can also remove a channel without turning Claude off there first, whereas other organizations get the `400` error `slack_channel_enabled` for that attempt. These rules of the beta, which is for Claude Enterprise organizations only, apply under a restricted compliance configuration such as zero data retention.